**Q: My setup script runs `claude plugin marketplace add` every time. Will it fail on the second run?**

A repeat add isn't treated as a failure. If the marketplace is already on disk, Claude Code exits `0`. For an add with `--scope project`, the output is:

```text
Marketplace 'your-marketplace' already on disk — declared in project settings
```

A source in a format Claude Code doesn't recognize is a failure. In that case the command exits `1` and prints:

```text
Invalid marketplace source format. Try: owner/repo, https://..., or ./path
```

Both a first add and a repeat add exit `0`, so the exit code alone won't tell your script which one happened.